Pendo's connector for Claude supports real-time product data integration, according to its listing in the Claude marketplace. The listing gives four example tasks for this integration: customer call preparation, adoption analysis, churn investigation, and support ticket enrichment. It introduces them with the words "tasks like," so the four are presented as examples of use and not as a complete list.